An elementary or high school teacher in the United States who wants Claude's help with lesson planning and teaching feedback does not have to pay for it, provided they are verified as a K-12 educator. Anthropic offers this no-cost access through Claude for Teachers, which has been released and can be used now. Verification is part of the condition: the free access is stated for US K-12 educators who are verified.